**Q: All three Claude Ship agents are off, yet my developers can still run `/ship`. Bug?**

That's expected behavior. Turning off the Claude Ship agents for GitHub pull requests (Claude Approvals, PR Steward, and Code Review) doesn't disable the `/ship` and `/steward` commands. Both stay on afterward, and you have to turn them off separately.

The `/ship` command runs in Claude Code and gives a developer a review and fixes locally, on one of their own pull requests. If your Team or Enterprise organization wants a full shutdown, treat it as two jobs. First turn off the agents in the order Claude Approvals, PR Steward, Code Review, and then turn off `/ship` and `/steward`.